**Q: I assumed Claude Code's `/ship` command was GitHub-only. My team uses GitLab on our own server. Are we out of luck?**

No. `/ship`, the Claude Code command that opens a pull request, reviews it, and works on feedback and failing checks, supports four code hosts: GitHub, GitLab, Bitbucket, and Azure DevOps. It can be set up on a public host or on your company's own server.

GitLab's term for a pull request is a merge request, so read "pull request" as "merge request" in your case. You need Claude Code v2.1.348 or later for hosts other than GitHub. Connecting your own GitLab server doesn't work with a Claude API key, a cloud provider, a Claude apps gateway, or a HIPAA-ready organization. Connect only a server you trust, because `/ship` sends your saved password or token to its web API.